**Letting Claude send messages back through a channel**

Two-way channels in Claude Code, which are MCP servers in research preview that Team and Enterprise organizations must enable, need a tool Claude can call to respond. The `webhook.ts` sample in TypeScript requires a conversation ID and message text, both strings. On a call, its `CallToolRequestSchema` handler delivers the message and returns `{ content: [{ type: 'text', text: 'sent' }] }`, while unrecognized tool names raise an error. The tool is named `reply` and is listed like this:

```ts
mcp.setRequestHandler(ListToolsRequestSchema, async () => ({
  tools: [{
    name: 'reply',
    description: 'Send a message back over this channel',
    inputSchema: {
      type: 'object',
      properties: {
        chat_id: { type: 'string', description: 'The conversation to reply in' },
        text: { type: 'string', description: 'The message to send' },
      },
      required: ['chat_id', 'text'],
    },
  }],
}))
```